Ninety days after a federal complaint is filed is the benchmark for service of process under FRCP 4(m), a period that the court can extend. For the conference under FRCP 26(f), the timing is ahead of the scheduling order, typically around 21 days before Rule 16, though this varies with local rules. Both entries serve as plausibility checks and not as holdings in the federal table of Anthropic's legal-clinic plugin.